# Decision guide: send `version` when updating a Managed Agents agent, or leave it out?

Agents in Claude Managed Agents (beta) carry a `version` number that starts at 1. An update request may include a `version` field, which turns the update into a conditional one. The field is optional, and a supplied value must be 1 or higher.

| | `version` supplied | `version` omitted |
| --- | --- | --- |
| When the update applies | Only if the agent is still at that version | Whatever the current version is |
| After someone else's change | 409 error | Last write wins on the same field or `metadata` key, and neither caller gets an error |
| Suited to | Interactive callers (the recommended default) | Declarative apply loops that own the agent |

**Supply it** for interactive callers. In the Python SDK, with `agent` holding the last copy that was read:

```python
updated_agent = client.beta.agents.update(
    agent.id,
    version=agent.version,
    system="You are a helpful coding agent. Always write tests.",
)

print(f"New version: {updated_agent.version}")
```

A stale number fails with a 409 even when the fields being sent are identical to what is stored. Recovery consists of reading the agent again and retrying.

**Leave it out** when a loop is the owner of the agent, for example a CI job that syncs checked-in agent definitions:

```python
unconditional_agent = client.beta.agents.update(
    agent.id,
    description="Writes and reviews code.",
)
```

The cost of this form is that overwrites are silent: of two concurrent updates to one field, the later value is kept. A request can also fail with a 429 error when too many writes arrive at the agent at once.

Amazon Bedrock handles some agent behavior differently.